Oskar coordinates volunteers at a museum and uses his organization's Claude account with memory switched on, the feature that keeps context between chats. Last month he told Claude about a spring schedule that has since been scrapped. He deleted that conversation and assumed the old plan was gone with it.

The assumption is wrong. Deleting a chat in Claude doesn't delete what Claude remembered from it. People can delete individual memories, though, so Oskar's fix is to delete the memory about the outdated schedule.

This applies where memory is active. On Team and Enterprise plans an Owner turns it on under Organization settings > Capabilities, and it stays off for each person until they switch it on under Settings > Memory. It isn't available with HIPAA or public-sector agreements.